"Anything above fifty presses, I just round down to fifty," explains the developer of a genealogy tool in which Claude pages through scanned parish records in a desktop viewer. He clamps off-screen clicks to the nearest edge too.

He is right that a limit is needed: the beta computer toolset in the Claude Python and TypeScript SDKs puts no cap on a `duration`, a `repeat` count, or a `scroll_amount`. The clamping is the mistake. His driver, the code operating the desktop, should refuse input the desktop shouldn't honor, such as a point outside the screenshot, a `wait` of several minutes, or a very large `repeat` or `scroll_amount`. Refusing means raising `ToolError` in Python or throwing it in TypeScript, instead of moving the value into range. A relocated point would click where Claude didn't choose.

```python
from anthropic.tools import ToolError

def check_repeat(repeat: int) -> None:
    if repeat > 50:  # this application's own limit
        raise ToolError(f"repeat={repeat} exceeds the limit of 50")
```